A ski resort's lift-status MCP server is tunneled to Claude from three VMs. An administrator replaced the token in the Claude Console on Friday and left the host updates for Monday. One VM rebooted on Saturday and has been unable to reconnect since.

For MCP tunnels on Claude Platform (research preview) deployed with Docker Compose, clicking **Rotate token** invalidates the current token immediately. From that moment until a host has the new `TUNNEL_TOKEN` and a restarted cloudflared container, any cloudflared restart on that host, whether from a crash or a reboot, leaves it unable to reconnect.

The administrator copies the new token from the tunnel detail page and runs this in `mcp-tunnel/` on all three hosts:

```bash
export TUNNEL_TOKEN='eyJ...'
docker compose up -d cloudflared
```

Future rotations should be followed promptly by updates on every host.